Closing a litigation matter has legal consequences: active tracking stops, an associated legal hold may be affected, and the company's final record is established. A user whose role is Non-lawyer under `## Who's using this` in the plugin's CLAUDE.md is therefore to be warned of these effects, told that `/legal-hold --release` is run separately if appropriate, and asked about attorney review. Neither the close fields nor the close entry may be written absent an explicit yes. Claude receives these instructions from the matter-close skill of the litigation-legal plugin in Anthropic's claude-for-legal repository.